**A project is paused, and I was thinking of tidying up by removing its channel from Claude Tag, then setting it up again when work resumes. Claude would pick up where it left off, wouldn't it?**

It wouldn't, because the removal is permanent. Claude Tag is Claude working as a teammate in Slack, and taking a channel out of it deletes that channel's sessions and its memory, with no undo. When the project restarts, the deleted sessions and memory won't be there to resume. Account for this in any cleanup script built on the Claude Tag API, the beta API that Claude Enterprise organizations use to manage these channels: remove a channel only when losing its sessions and memory is acceptable.